Every table at a board game café can ask a tablet to settle rules disputes, and the developer's draft rebuilds the assistant's persona from scratch for each table. Claude Managed Agents splits this into two objects. An agent holds the `name`, `model`, `system` prompt and `tools`, and it is reusable and versioned. A session is one running instance that points to an existing agent by ID and is meaningless without one. In the TypeScript SDK:

```ts
// Once
const agent = await client.beta.agents.create({
  name: "Rules Referee",
  model: "claude-opus-5-6",
  system: "You settle board game rules questions.",
  tools: [{ type: "agent_toolset_20260401",
            default_config: { permission_policy: { type: "auto" } } }],
});

// Per table
const session = await client.beta.sessions.create({
  agent: agent.id,
  environment_id: environmentId,
});
```

The café stores the agent's ID and reuses it. A bare ID string selects the agent's latest version.